**First week with the Claude API here. Caching seems to require choosing exactly which block to tag, and I'm worried I'll pick badly. Can the API choose for me?**

It can, and that's the recommended approach. It is called automatic caching. Add `cache_control: { type: "ephemeral" }` as a top-level parameter of `client.messages.create`, at the same level as `model` and `messages`. The Claude API then caches the last cacheable block in the request, and you tag nothing by hand. In the TypeScript SDK:

```typescript
const response = await client.messages.create({
  model: "claude-opus-5-6",
  max_tokens: 16000,
  cache_control: { type: "ephemeral" },
  system: "You are an expert on this large document...",
  messages: [{ role: "user", content: "List the main arguments" }],
});
```

Caching is still a prefix match, so any byte change in the prefix invalidates everything after it.